Streaming with structured outputs or strict tool use on Claude Sonnet 5.6 delivers output in larger pieces. The pause between two events can last as long as 30 seconds. When you migrate streaming code to this model, review any idle timeout (the limit on how long to wait for the next event), and raise it if it is short.